**Questions and answers: building and checking your first Claude Code hook**

These answers follow Anthropic's December 11, 2025 article on configuring Claude Code hooks, which are shell commands that run automatically when a chosen event occurs in a session.

*Where should I begin?*
Choose one simple hook that fixes an actual friction point in your workflow, get it working, and expand based on what you learn. Anthropic calls a PostToolUse formatter hook, which runs your formatter after file changes, a good first choice, since you see the result right away.

*How can I watch Claude while it works?*
Each session is logged to a JSONL transcript file. Running `tail -f /path/to/transcript.jsonl | jq .` against that file shows the activity in real time.

*Will the transcript explain why my hook blocked an action?*
No. Transcripts record Claude's actions and leave out a hook's reasons for approving or blocking. Anthropic's advice for that kind of debugging is to put logging inside the hook scripts.

*How does a logging wrapper attach to an existing hook?*
A wrapper is a small script that logs details of a run and passes the input to your real command. You prepend it to the tool call in the hook's `command` field. Anthropic's example wrapper is called log-wrapper.sh, and it appears in a PreToolUse hook that uses the matcher "Bash" to filter for the Bash tool:

```json
{
  "hooks": {
    "PreToolUse": [
      {
        "matcher": "Bash",
        "hooks": [
          {
            "type": "command",
            "command": "log-wrapper.sh your-tool-command.py"
          }
        ]
      }
    ]
  }
}
```

The name your-tool-command.py stands in for whatever script you have written.